Structured outputs carry stable status on the Claude API and on Microsoft Foundry. The same status holds for Claude Models on Google Cloud in both of its variants, the one managed by Anthropic and the one managed by Google. With this feature, a developer includes a JSON schema in a request and receives a response from Claude that follows it.